**When included Claude usage comes back**

Paying to keep working past a limit doesn't move the reset time earlier or later on a paid Claude plan. Every five hours the session limit renews on most paid plans, though verified Ultra accounts don't have that limit. Once a week the weekly limit renews, as does the separate Fable weekly limit on Max and Ultra. These schedules stay the same whether or not a subscriber spends usage credits, the purchased balance billed at standard API rates.